**Timeline: a customer links its organization for billing**

Suppose a translation product wants one customer, a publishing house, to link its organization for billing through Claude Platform OAuth (beta; endpoints and parameters can change). The stages below show what exists at each point.

**Before anything starts.** There are two Claude organizations, meaning organization accounts with Anthropic. The product's company owns one and the publishing house owns the other. In either, a member who holds the Admin role or the Billing role is what Claude Platform OAuth calls an administrator.

**The customer gets a stand-in.** The product's company needs a user profile for the publishing house. This record represents the customer, and it sits in the product company's own Claude organization, not in the customer's.

**The back end pushes the request.** Linked billing requires a pushed authorization request (PAR, RFC 9126). The back end sends the authorization parameters to `auth.claude.com` and is given a `request_uri` for the browser redirect. Like every authorization request, this one must use PKCE (RFC 7636) with `S256`. A missing PKCE challenge, or a `user_profile_id` that isn't an active user profile in the product company's organization, returns `invalid_request`.

**The code is exchanged.** If the code doesn't match the `code_verifier` or the `redirect_uri`, the token endpoint answers `invalid_grant`, and the mismatch uses up the code.

**The link is on record.** The record of the link is a connection, recognizable by an ID that begins with `ocon_`. This customer's connection joins the publishing house's Claude organization to the user profile that stands for it. A sign-in connection is the other kind: it joins an individual person's Claude account to the app.